`ReviewExpiryDays` is the only setting through which you should change the lifecycle rules of a customer-owned Amazon S3 bucket for Enterprise Frontier Safeguards (EFS, in beta). Don't add your own lifecycle rule that expires or archives objects, and don't turn on S3 Object Lock. Either change makes the bucket fail **Test setup**, which a bucket passes to become **Ready**, and also Anthropic's daily check.